**Q: Claude Desktop installed fine on Windows, but Cowork says "Missing HCS services: HNS, vmcompute, vfpext." I already shut down and powered back on.**

The Virtual Machine Platform service stack, which Cowork needs, isn't registered on the machine. This can happen even after a successful Claude install. Check the feature and its services:

```powershell
Get-WindowsOptionalFeature -Online -FeatureName VirtualMachinePlatform
Get-Service vmcompute, hns
```

If the feature is disabled or the services are missing, re-enable it:

```powershell
Enable-WindowsOptionalFeature -Online -FeatureName VirtualMachinePlatform -All
```

Then choose Restart. Shutting down and powering on is not equivalent, because with Windows Fast Startup enabled a shutdown cycle can leave the virtualization services uninitialized.